**Q: I got a prompt cache hit on my follow-up request, so I figured the variables and files from Claude's code execution run were cached with it. Is that how it works?**

No. On the Claude API, the code execution tool's container state is independent of the prompt cache. The prompt cache covers the request prefix (`tools`, `system`, `messages`), so a hit says nothing about what the container holds, and neither does a miss.

One caching behavior does involve code execution, because it is a server tool. If your request has at least one `cache_control` marker, the API automatically places a cache breakpoint on the tool's result before the next iteration of the agentic loop, always with the 5-minute TTL. That breakpoint caches the prompt prefix, and the container's state remains a separate matter.